"The expanding toolkit", a session at Anthropic's Code w/ Claude 2026 event, came with a description claiming that a shift had taken place over the previous year. Capabilities that "used to require heavy scaffolding", meaning supporting structure built outside the model, had moved into the model itself. The description named four examples: reliable tool use, context management, writing and running code, and computer use. It ended the list with "and more", so the four were not presented as the complete set.